**When a SAML organization refuses Claude Code's repository access check**

Some GitHub organizations enforce SAML single sign-on, and a GitHub CLI token has to be authorized for such an organization before GitHub accepts Claude Code's access check. That check runs through the GitHub CLI ahead of setup, after you choose a repository in `/install-github-app`. If your `gh` token lacks the authorization, GitHub turns the check down, and the wizard responds with a warning titled `Single sign-on authorization needed`, which names the repository and lists how to authorize.